Questions about a record's fate in LeanData, such as how it was routed, what its history shows, and whether a notification or meeting took place, can be put to Claude by an admin. Claude can explain the routing, trace the history and confirm those events when it is connected through the LeanData MCP, which the Claude marketplace lists as a plugin.